The streaming tool runner in the Anthropic Go SDK, a beta helper created with `client.Beta.Messages.NewToolRunnerStreaming`, runs Claude's tool calls but does not validate tool input against the tool's schema. When `EagerInputStreaming` is set on a runner's tool, through a `BetaToolParam` in `params.Tools`, the tool's handler (the Go code that executes the call) should check the input that it receives.